To learn when a specific version of a Managed Agents agent on Amazon Bedrock was written, read `updated_at` from the `anthropic_beta_bedrock_agent` data source in the Anthropic Terraform provider. The creation time of version 1 is in `created_at`, a value that stays identical whichever version you retrieve. Whether the agent is archived shows in `archived_at`: it holds the archive time, or null for an agent that is not archived.

```hcl
data "anthropic_beta_bedrock_agent" "v2" {
  agent_id = "<agent ID>"
  version  = 2
}

output "written" {
  value = data.anthropic_beta_bedrock_agent.v2.updated_at
}
```